Ten or more variations in multiple aspect ratios, each made by duplicating a Figma frame and pasting in a headline fetched from a Google Doc, was how visual ads got produced before Claude Code entered the picture. Text ads followed a similar routine of drafting headlines and descriptions in Google Sheets, counting characters manually and copying them into Google Ads. This was the old workflow of Anthropic growth marketer Austin Lau, who said, "All that time adds up very, very quickly."